Typing `client.` and scrolling through editor suggestions is how one developer of a birdsong field-guide app has been discovering what Anthropic's Rust SDK can do. He keeps suspecting there are calls he hasn't seen, and he would like a whole working program to compare against his own.

Both are already on his disk. After the `anthropic` crate is installed, its source sits under `~/.cargo/registry/src/`. Two things in the crate's folder answer his questions. The file `api.md` lists every method that the SDK offers for the Claude API, and the `examples/` directory contains complete programs.

Reading them there has a practical benefit. The Rust SDK is in beta, and a minor release (0.1 to 0.2) can change its interface, so the copy installed with the crate is the one to check his field-guide code against.